**Q: I thought EFS needed its own dedicated user profile. This customer already has a `uprof_` ID in our database, so do they get a second one just for EFS traffic?**

No second profile. On Claude Models on Google Cloud (Google managed), the standard onboarding for Enterprise Frontier Safeguards (EFS, in beta) creates a user profile and marks it as eligible in one call, but those steps are for a new end customer. When the customer already has a profile, you mark the existing one as eligible instead of creating another.

Keep using the `uprof_` ID you have. Before sending requests, retrieve the profile and check that `programs.efs.status` is `active`.